**Q: I like to trace totals back to the underlying rows myself. My understanding is that the Excel file from the Small Business plugin's report-builder skill includes the raw data. Is that right?**

Yes. The XLSX workbook that report-builder produces puts the raw pulled data on its final tab, specifically so the owner can check the math. The rest of the layout is also fixed: a summary tab comes first, and each metric group gets a tab of its own. Anthropic's skill also tells Claude how to make the file, which is to build it with a script rather than by hand. You receive the workbook after the chat summary, which the skill always delivers first.